**Q: I have a working Messages API client for `bedrock-mantle`. Is running Claude Managed Agents on Amazon Bedrock just more calls on that setup?**

Treat it as a separate integration. Claude Managed Agents is available on Amazon Bedrock, but it has its own endpoint, its own client and setup, and its own permission policy defaults. The "Claude Managed Agents for Amazon Bedrock" guide covers those.

Two references that you may have used for the Messages API don't apply to it. The list of features unsupported on `bedrock-mantle` doesn't cover Managed Agents, which has its own account of what differs on Amazon Bedrock. The region table for the Messages API doesn't cover it either, because Managed Agents has a separate list of AWS regions.